Farmers upload soil lab results to an agronomy service that recommends fertilizer plans. Its requests to Claude Opus 4.7 never said how hard the model should work, and the developer wants the same level after changing the model ID.

That setting is effort, and its default differs. Claude Opus 5, 4.8, 4.7, 4.6 and 4.5, Claude Sonnet 5.5 and Claude Sonnet 5 default to `high`. Claude Opus 5.6 defaults to `medium`, so a request that omits effort still succeeds but runs one level lower. Set `output_config.effort` explicitly to keep the earlier level:

```json
{
  "model": "claude-opus-5-6",
  "max_tokens": 4096,
  "output_config": { "effort": "high" },
  "messages": [{ "role": "user", "content": "..." }]
}
```

The field is `outputConfig.effort` in Java and PHP, and `OutputConfig.Effort` in C# and Go. The developer can also test several levels on sample lab reports before choosing one.